You send a prompt in the Claude Code extension for VS Code and Claude never answers. The way to investigate is to search for a fuller error outside the chat panel and then file a report about the problem. The terminal is the place to look: install the standalone Claude Code command-line interface and run the `claude` command, watching for an error with more detail.